**Where new teammates and sessions open**

The directory that the shell most recently changed into with `cd` stopped deciding the starting location on November 13, 2026, when Claude Code 2.1.325 switched to the session's own folder. This applies to new sessions launched from the agents view that ← opens, and to teammates running in iTerm2 or tmux.